**Why a plugin's agent is available in some eval runs and missing in others**

An agent shipped in a Claude Code plugin is reachable only while that plugin is loaded, under a name that joins plugin and agent, such as `my-plugin:code-reviewer`. Since `claude plugin eval` by default also runs each case without the plugin as a baseline, those runs have only agents that exist independently, the built-in subagents among them. An attempt to dispatch the plugin's agent in a baseline run therefore fails, and nothing needs fixing. The failed Agent tool call reads `Agent type '<plugin>:<agent-name>' not found. Available agents: ...`. Passing `--ablation none` skips the baseline.